Thinking tokens on Claude Opus 5.5 are billed at the output rate of $20 per million, five times the $4 per million input rate (USD). Take a Claude API request with a 2,000-token prompt, 3,000 tokens of reasoning, and a 500-token answer. The prompt costs $0.008, the answer $0.01, and the thinking $0.06, which makes thinking the biggest item. The next turn brings the 3,000 thinking tokens back as input, alongside the prompt and the answer.